**Saved report definitions in the report-builder skill**

Anthropic's small-business plugin, published in the GitHub repository anthropics/knowledge-work-plugins, includes a skill named report-builder. One of the skill's reference files, `reference/saved_reports.md`, acts as its memory: it holds the definitions of reports that the business owner has already built. As shipped, the file lists no reports, and the first entry is appended after that report's first run.

The skill instructs Claude to read this file before putting any questions to the owner. Its stated reason is that re-interviewing someone about a report they defined last month is "the fastest way to make this skill feel broken."

Each stored definition follows one template:

```
### <Report name>
Created:   <YYYY-MM-DD>
Last run:  <YYYY-MM-DD>
Cadence:   <one-off | weekly | monthly | quarterly>

<the full spec, in the format from report_spec.md>

Revisions:
  <YYYY-MM-DD> — <what changed and why>
```

A `###` heading carries the report's name. Two dates follow, one for creation and one for the latest run, both written year, month, day. The cadence, meaning how often the report runs, takes one of four values. The body is the complete specification, laid out in the format that `report_spec.md` defines, and the entry closes with a list of dated revisions.

That final list supports the file's rule on editing. Claude is told to append a new entry after each Step 7 of the skill's workflow and never to overwrite an entry. When a report changes, the existing entry stays in place and a dated revision line is added beneath it.